**Decision guide: ready-made or custom MCP Servers with the ServiceNow connector for Claude**

The ServiceNow connector, listed in the Claude marketplace, links Claude directly to ServiceNow via ServiceNow Action Fabric so that users can trigger, automate and orchestrate enterprise workflows. Its listing presents two routes involving MCP Servers, along with one condition that affects the tools a user has.

**Start with how the connector was set up.** Where a ServiceNow admin provisioned it for the whole organization, the admin's configuration is reflected in the tools available to users there. The listing puts it this way: "If your ServiceNow admin provisioned this connector for your organization, your available tools reflect their configuration."

**Then consider the two routes.**

- *Using an out-of-the-box server.* ServiceNow App teams have built these MCP Servers, and they are domain specific. A team that takes this route uses a server that already exists.
- *Building a custom server.* Users can create their own ServiceNow MCP Servers. They do so with ServiceNow platform capabilities that their teams already use today.

A team that wants an existing domain-specific server would look to those from ServiceNow App teams, while a team that wants a server of its own making would build a custom ServiceNow MCP Server.